**Q: What is a custom skill in Claude actually for? And do I need to be a programmer to make one?**

A custom skill gives Claude specialized knowledge and workflows that are specific to your organization or to the way you personally work. A company might use one to hold its brand guidelines, so that Claude applies the official colors and fonts to presentations and documents.

Programming isn't required. The simplest skill is a few lines of instructions. At the other end of the range, a skill can be a multi-file package that includes executable code. Whichever size you build, code execution has to be enabled for skills to work. They are available on the Free, Pro, Max, Ultra, Team, and Enterprise plans.